**We finished instrumenting with Product Tracking Skills a while back, and now we're shipping a new feature. What do I run?**

Run /product-tracking-instrument-new-feature. This skill in the Product Tracking Skills plugin from the Claude plugin marketplace updates your tracking plan when features ship or change, so it applies both to a brand-new feature and to a modified one. It is the skill meant for use as the product evolves, after the initial lifecycle that ends with /product-tracking-implement-tracking. The plugin's listing also suggests a plain-language prompt that fits this moment: "what tracking does this new feature need?"